A greenhouse-monitoring startup's assistant keeps paying to rewrite its cached prompt on the Claude API, although the pull request looked clean: same instructions, same tool list, nothing dynamic in sight. Rereading the code is unlikely to help, because the prompt cache is keyed on the exact rendered bytes, and some changes only appear once the request is built.

Comparing real traffic exposes them. Log the full JSON bodies of consecutive requests, remove the `cache_control` markers, and diff neighboring pairs. This catches the class of bug that code review misses:

- serialization that is nondeterministic;
- a library that reorders keys or fields;
- a value that holds steady within one request but changes between requests.

Ignore the newly appended turn at the end. The first mismatch in the region both requests share is where the cache was invalidated.